**Self-test with answer key: programmatic tool calling on the Claude API**

Programmatic tool calling lets Claude write Python that calls your tools from a code execution container. Fill in each blank, then compare with the key.

1. A request enables the feature with ____ entries in its `tools` array.
2. A response arrives with `stop_reason: "tool_use"`. Claude's code is ____.
3. Three lookups do not depend on each other. Claude's code can run them together with ____.
4. Before sending anything, you can confirm model support by reading ____.
5. A script checks budgets for 20 employees. It returns ____.

**Key**

1. Two. One is the code execution tool, at this version or a later one:

```python
{"type": "code_execution_20260120", "name": "code_execution"}
```

The other is a custom tool carrying `name`, `description`, `input_schema` and `"allowed_callers": ["code_execution_20260120"]`.

2. Paused. It completes only after you return the tool result. The same response includes a `container` ID, and its `tool_use` block has a `caller` field that identifies the code execution run behind the call.

3. `asyncio.gather`. Parallel calls are possible because tools that allow a code execution caller are exposed as async Python functions, and the code waits on them with top-level `await`.

4. The `capabilities.code_execution.supported` value that the Models API gives for the model.

5. Only the employees who exceeded their limits. The single script does all 20 lookups and the filtering, replacing 20 model round trips that would have pulled thousands of expense line items into context. Hundreds of kilobytes shrink to a few lines.